The internal help contact and support contacts are two separate settings in Claude. An internal help contact, available on Team and Enterprise plans, is a person or team inside the organization whom members contact about access, seats, and features the organization manages. Support contacts serve another purpose: on Enterprise plans, they control who can reach Anthropic's human support team.